A cache read is the reuse of input that prompt caching has already stored on the Claude API, and it is billed at a small fraction of the base input price. The fraction is not one number shared by all Claude models. Each model has its own, so a cost calculation needs the figure for the specific model handling the requests, which the Pricing page lists. A value remembered from one model should not be carried over to another.